Trainee firefighters use a study chatbot written in Python. It asks Claude Opus 5.5 for quick answers, and the developer wants declined questions to reach another model without an `if` block around every call.

Client-side fallback with `BetaRefusalFallbackMiddleware` does this. Attach it once to the Anthropic Python SDK client:

```python
from anthropic import Anthropic, BetaRefusalFallbackMiddleware

client = Anthropic(
    middleware=[
        BetaRefusalFallbackMiddleware([{"model": "claude-opus-4-8", "speed": None}]),
    ],
)

response = client.beta.messages.create(
    model="claude-opus-5-5",
    max_tokens=1024,
    speed="fast",
    messages=[{"role": "user", "content": "What are the warning signs of a backdraft?"}],
)
print("Served by", response.model)
```

The request uses fast mode through `speed="fast"`. In the fallback entry, `None` removes `speed` from the retry, so a refused request goes to Claude Opus 4.8 at standard speed. `response.model` names whichever model served the answer. Use `None` here, not `"standard"`.